Four uses of AI cannot be cleared by asking the policy owner in Claude Academy's example policy for nonprofits. Staff may not let Claude's output be the final word on a client's eligibility, benefits or services. They may not impersonate a real person. Work the policy covers may not be done in a personal Claude account or another AI tool. Client health or disability records may not be entered, except where the organization has the HIPAA-ready version of Claude, offered only on Enterprise plans. These rules bind every staff member without an exception process and form the "Not permitted" tier.